**Building a lookup table of cited documents for a Claude request**

An application that shows readers where an answer came from needs a list mapping each citation to the right document. For the Claude API, build one list for the entire request: go through all messages in order, collect every document content block, and number them from 0. A separate list per message would give wrong matches, since the count does not reset between messages. The position in that request-wide list is the number that a citation reports as `document_index`.